Daniel asks Claude Code to "clean up the billing module" and comes back to find changes that reach further than he had in mind. His workaround has been to chop every job into tiny prompts, which defeats the purpose of a long session.

What Daniel lacks is a defined scope, and plan mode is the Claude Code feature for that. Plan mode is used to scope work, so he can use it to settle the extent of the billing cleanup instead of slicing it into fragments. It is one of several ways to steer a long session, alongside directing compaction so summaries keep what matters and using the rewind menu to course-correct. The Claude Academy course Claude Code in Action teaches scoping with plan mode as part of steering the work.